A developer at a podcast studio has written code that runs whenever Zoom reports a recording event. It does all its slow processing first and replies to Zoom only when everything is finished. A colleague reviewing the code asks whether that order is acceptable.

It isn't, under the guide "Server-to-Server OAuth With Webhooks" in the partner-built Zoom plugin from Anthropic's knowledge-work-plugins repository. One of the guide's hard requirements for a webhook handler, the code that receives events Zoom pushes to your endpoint, reads: "Respond `200` quickly; do heavy processing asynchronously."

The guide's architecture shows the shape to follow. When Zoom calls the webhook endpoint, the handler verifies authenticity and enqueues asynchronous work. For the studio, that means verifying the request, putting the slow recording job on a queue, returning `200` promptly, and letting the heavy processing run separately from the response.